Diego pasted the web address of his team's tool server into his Claude Code configuration and got back "command: expected string". He never intended to run a command, and he spent twenty minutes hunting for a typo. His entry looked like this:

```json
{ "url": "https://tools.example.com/mcp" }
```

The entry configures an MCP (Model Context Protocol) server, and it has a `url` but no `type`. For that case the "command: expected string" message was misleading. Claude Code 2.1.202 (July 6, 2026) replaced it with a clearer error that suggested adding `"type": "http"`. Following the suggestion gives Diego this server config:

```json
{ "type": "http", "url": "https://tools.example.com/mcp" }
```

On a version older than 2.1.202, a config with `url` and no `type` produced the old wording, so the missing `type` field is the thing to check.